**Worked example: two picks in Claude Academy's "claude-for-work" collection**

Dana wants to use Claude at her job, so she opens the "claude-for-work" collection on Claude Academy at academy.claude.com/collections/claude-for-work. This example follows the decisions she makes at two steps of that collection.

At the step titled "Hand off a whole task", the prompt reads "Try it on something real. Pick one:". Dana takes two instructions from those words. She is to select a single option, and she is to apply it to something real. For her, that means bringing a task from her own job to hand to Claude.

The step titled "Set up your everyday tools" also asks for one choice, and it names two possibilities: working in a spreadsheet with Claude, or making a slide deck. Dana spends much of her week in spreadsheets, so she picks the spreadsheet. Her colleague Omar, who has a presentation coming up, reaches the same step and chooses the slide deck instead. Both have done what the step asks, because either option counts as the one pick.

When a third coworker asks where the collection covers spreadsheets and slides, Dana points to "Set up your everyday tools". For delegating a complete task to Claude, she names "Hand off a whole task".